**Q: We're on a Claude Team plan and retired an internal MCP server. Does every member have to delete the custom connector separately, and who's allowed to?**

One removal covers everybody. On Team and Enterprise plans, an Owner goes to **Organization settings > Connectors**, opens the three-dot menu on the connector's row, selects the removal option, and confirms. The wording varies; it may read **Remove from your team** or **Remove from your organization**. This removes the connector for everyone in the organization, so be sure nobody still depends on it. On your Team plan the job falls to an Owner. On Enterprise plans, a member whose custom role includes managing the organization's libraries can remove it too.